# How to give a Python agent tools from an HTTP MCP server

This procedure uses the Python Claude Agent SDK (`claude_agent_sdk`). It relies on the Model Context Protocol (MCP), the open standard that links AI agents to outside tools and data. MCP spares you from implementing tools yourself when the agent needs a database, an API like GitHub or Slack, or another service.

1. **Describe the server.** Add an entry to `mcp_servers` in `ClaudeAgentOptions` with `"type": "http"` and the server's URL. The dictionary key is the server name.
2. **Permit its tools.** Add `mcp__<server-name>__*` to `allowed_tools`. The wildcard covers every tool that the server offers, so `mcp__claude-code-docs__*` permits all tools from `claude-code-docs`.
3. **Read the result.** Iterate over `query()` and keep the `ResultMessage` whose `subtype` is `"success"`.

```python
import asyncio
from claude_agent_sdk import query, ClaudeAgentOptions, ResultMessage


async def main():
    options = ClaudeAgentOptions(
        mcp_servers={
            "claude-code-docs": {
                "type": "http",
                "url": "https://code.claude.com/docs/mcp",
            }
        },
        allowed_tools=["mcp__claude-code-docs__*"],
    )

    async for message in query(
        prompt="Use the docs MCP server to explain what hooks are in Claude Code",
        options=options,
    ):
        if isinstance(message, ResultMessage) and message.subtype == "success":
            print(message.result)


asyncio.run(main())
```

You don't need a separate connect step. MCP servers begin connecting as the session starts, and the first turn holds for some of them so that Claude has their tools immediately. Not every server is waited for. One that hasn't finished connecting when the first turn begins is listed as `pending` in the init message, the startup message that reports each server's status. Such a server goes on connecting in the background, and its tools become usable by Claude once the connection is made.